**Worked example: a forecast review followed by a stock review with TrueGradient Planning Analysis**

Suppose a planner wants to use the TrueGradient Planning Analysis plugin for Claude to check how a forecast has moved and then examine inventory.

**Step 1: Confirm the prerequisite.** The plugin needs the TrueGradient connector, which can be found in Claude's connector directory. The plugin's included Truegradient connection points to mcp-server.truegradient.ai.

**Step 2: Survey the skills.** Five are included: truegradient-forecast-lookup, truegradient-forecast-accuracy, truegradient-forecast-risk, truegradient-forecast-change and truegradient-supply-inventory. This review calls for the last two.

**Step 3: Compare forecasts.** The planner asks what differs between the frozen baseline and the current operational forecast. Those two are examples of TrueGradient forecast families, and the request fits truegradient-forecast-change. The marketplace listing describes that skill as comparing two families within one experiment and reporting exactly what changed, so the planner picks both families from the same experiment.

**Step 4: Review supply.** Next come questions about how much stock is on hand, how many days of cover remain, and when a stockout would occur. These fall to truegradient-supply-inventory, which draws its answers from TrueGradient inventory-optimization data. The same skill covers total inventory, reorder plans, reorder points and quantities, safety stock and excess, so follow-up questions about reordering or excess stock stay within its listed scope.